**The after-session push broke once the host's credentials were removed**

Nomvula wrote a script that pushes results after every Claude Code session on her self-hosted runners ends. When she let Anthropic handle git, she removed the host's credentials. Pushes inside sessions still work, but her script's push now fails.

The Anthropic git proxy (`--use-anthropic-git-proxy`) covers the runner's clone and the session's own fetches and pushes. Pushes from the host fall outside it: the runner's `--push-outcome-on-release` push and any push a `post-session` hook makes still use the runner host's own git credentials and its network path to `github.com`.

She needs to restore both. The credentials must stay out of the global git config, which the runner deletes and replaces; `GIT_SSH_COMMAND` pointing at a narrowly scoped key, kept where sessions can't write, is one option. Self-hosted environments are in public beta on Team and Enterprise plans.